# Code review: handling Create Plugin failures in Python

This Python function decides what to do after a failed `POST /v1/organizations/plugins`, the Create Plugin call in Anthropic's Plugins API (Claude Enterprise organizations only; not Claude Platform organizations, nor those with HIPAA readiness enabled). The argument `body` is the parsed JSON response.

```python
def next_step(status, body):
    code = body["error_code"]
    if status == 503:
        return "retry create"
    if status == 409:
        return "rename plugin"
    return "unknown"
```

**Wrong location.** The code is nested at `error.details.error_code`, not at the top level. The endpoint can also return the general HTTP errors of the Claude API, so the function needs a fallback path.

**Bad retry.** A 503 carrying `registration_pending` means the Plugin and its version are already stored but not yet usable in claude.ai. A second create would be refused with `plugin_name_taken`. The remedy is to create a version on the stored Plugin.

**Two conflicts merged.** Status 409 covers both `plugin_name_taken` and `skill_name_taken`. The second concerns a skill name in an upload to the organization's library marketplace, so renaming the Plugin does not address it.

**Known codes reported as unknown.** Status 400 can carry `cmek_key_disabled`, `cmek_key_network_blocked` or `unsupported_charset`, and status 403 can carry `sandbox_egress_restricted`. Report these by name.

```python
def next_step(status, body):
    details = body.get("error", {}).get("details") or {}
    code = details.get("error_code")
    if code == "registration_pending":
        return "create a version on the stored Plugin"
    if code == "plugin_name_taken":
        return "choose another plugin name"
    if code == "skill_name_taken":
        return f"rename skill {details.get('skill_name')} or remove the organization skill"
    if code in ("cmek_key_disabled", "cmek_key_network_blocked",
                "unsupported_charset", "sandbox_egress_restricted"):
        return f"stop and report {code}"
    return f"general HTTP error {status}"
```